**Q: How do I respond to Claude's `wait` call? Can I mark it `running` too if my job isn't done?**

A `wait` call can't be answered with a running result. With async tools on the Claude Messages API, you reply with an ordinary `tool_result` block in the next `user` message. Late results, the further results for calls that you earlier marked `running`, go in that same message. Here `toolu_02` is the `wait` call and `toolu_01` is the test run:

```json
[
  { "type": "tool_result", "tool_use_id": "toolu_02", "content": "A result arrived." },
  { "type": "tool_result", "tool_use_id": "toolu_01", "content": "1 test failed." }
]
```

If the job isn't finished, the answer is still an ordinary result whose text says that there's no news.